**We sign in to Claude Desktop on 3P with Microsoft Entra through Company Portal on Macs and the Windows account broker on PCs. Will `egressProxyUrl` route that sign-in?**

No. Brokered Microsoft Entra sign-in is handled by Company Portal on macOS and by Web Account Manager on Windows, and both of those follow the operating system's proxy settings. The keys that pin a proxy for Claude Desktop, `egressProxyUrl` and `egressProxyPacUrl`, don't govern this traffic. To send brokered sign-in through a particular proxy, set the OS proxy settings through the MDM (mobile device management) system that manages the device. In-app sign-in is a separate case that does use the app's proxy.